**Reading subagent history and system messages from a session**

Reviewing a session in the Claude Agent SDK for TypeScript can require more than the main conversation. Release 0.2.89 covered two such needs. System messages could be pulled into the session history by passing the `includeSystemMessages` option to `getSessionMessages()`. For the conversations that subagents held within a session, it supplied a pair of functions: `listSubagents()` and `getSubagentMessages()`.